**Walkthrough: how information moves through BEES at Brian Impact Foundation**

BEES, the Benevolence Enhancing Expert System, is a platform built by project director Soomin Syd Kim's team at the nonprofit Brian Impact Foundation. It relies on Claude to condense massive amounts of data into readable summaries of potential fellows, so that the team can widen its applicant pool and assess candidates more thoroughly. The team applies it to two jobs: identifying prospective fellowship candidates and reviewing fellowship applications. Anthropic's case study describes the flow as follows.

1. **Collection.** BEES gathers diverse types of data related to social problems and innovation from the open web.
2. **Analysis.** The raw data goes to Claude, which extracts potential candidate information, summarizes the contents, and analyzes the quality, structure and type of the data.
3. **Organization.** Working from the information that meets a certain quality threshold, Claude arranges it according to the criteria the foundation uses to assess applicants.
4. **Review.** Reviewers see the results in a custom web app designed to make it easy to look over everything about a prospective candidate or applicant.

Kim explained why this kind of material suits a language model: "Most of the data we use in the philanthropy sector is unstructured, so it is perfect for GenAI and large language models." She noted that investors performing due diligence face a similar problem.

The web app replaced a slower routine. Reviewers previously had to conduct laborious manual searches to gather information about each prospective fellow. Kim said of the change, "This is really huge in terms of improving efficiency in resource allocation."